# Data Sources Compared: What report-builder Pulls From Where

The report-builder skill, part of Anthropic's Small Business plugin, builds recurring business reports from connected tools. It instructs Claude to dispatch every source call in a single parallel batch, using the metric-to-tool mapping in `reference/data_sources.md`. The sources differ in what they provide and in their limits.

| Source | Data drawn | Limits and conditions |
|---|---|---|
| The ledger: MYOB, NetSuite, QuickBooks, Xero or Zoho Books, whichever is connected | P&L (profit and loss) lines, revenue, expenses, AR (accounts receivable) aging, AP (accounts payable), class and location splits | MYOB is P&L, AR and payables only, three financial years back |
| HubSpot | Deals, stages, owners, close dates, pipeline value | |
| PayPal, Square, Stripe | Settlements, fees, refunds, transaction detail | |
| Shopify | Orders, SKU-level revenue, fulfillment status | |
| Ramp, Expensify | Card spend and expense detail | Both are read sources in this skill; Expensify is read-only search |

Two kinds of overlap get their own rule. When two ledgers are connected, Claude asks the owner which one is the source of record and takes totals from that ledger. When Shopify and Stripe are both connected, the risk is double-counting, because a Shopify order and its Stripe settlement are one sale. In that case one of the two is picked as the revenue source, and the choice is noted.

Failure in one place is contained. If a source returns an error or comes back empty, the skill has Claude record that result and move on. Its wording is "Never block the whole report on one bad connector."